Part 0 of the cold-start interview in the regulatory-legal plugin (anthropics/claude-for-legal) asks who will use the plugin day to day. Three answers are offered. The first is lawyer or legal professional: an attorney, paralegal, or legal ops working under attorney oversight. The second is non-lawyer with attorney access: a founder, business lead, contracts manager, HR or procurement, with an in-house or outside attorney to consult. The third is non-lawyer without regular attorney access. The skill says of the Part 0 questions that they "shape how the plugin works, not what it can do."